The first operations hire at a ticketing startup for local theaters, Jordan, notices that the site passed every test yet the founder still answers support messages and writes the weekly report. Jordan wants to know what "ready" should look like. Two of the three Launch stage exit criteria in Anthropic's Founder's Playbook, a guide to building an AI-native startup, spell it out.

On the product side, the guide says it must handle production workloads: infrastructure is hardened, security and compliance are in order, and reliability holds under real production conditions, "not just the conditions you tested for." Passing tests is therefore not enough.

On the company side, operations must run without founder bottlenecks. Processes exist, automation is in place, and the founder is no longer the person personally handling support, triage, sprint planning or reporting. By that standard, Jordan's company has not met the operations criterion.